**Specification: a scheduled sweeper for Claude Managed Agents sessions, written in Go**

**Purpose.** Our webhook handler for Claude Managed Agents (beta) verifies the signature on every delivery, but a delivery can be missed. The sweeper is a scheduled job that lists our sessions and finds any that are waiting on us.

**Requirement 1: idle sessions.** For each idle session, the sweeper lists events with `Types` set to `session.status_idle`, `Order` set to `desc`, and `Limit` set to `1`. These capitalized names are the Go spelling, which C# shares. Operators who reproduce a check by hand use `--type`, `--order`, and `--max-items` in the CLI, or write the type filter as `types[]` in curl.

**Requirement 2: running sessions.** Our agents use async tools, so the sweeper must not skip a session because its status is `running`. With async tools, and also while workflow runs are open, a tool call can wait for our answer with no change to idle. The main service answers each call when its event arrives; the sweeper checks `running` sessions for calls still waiting.

**Requirement 3: our sandbox.** We host the sandbox ourselves. An `agent.tool_use` event may therefore be waiting for our sandbox to return the tool's result, and the sweeper's report should send such cases to the people who run the sandbox.

**Out of scope.** The sweeper supplements the webhook handler and does not replace it.